**Q: My older Claude API code has its own version and beta header values. What headers does the call for fetching a Managed Agents deployment take, and what should I put in them?**

Get Deployment (`GET /v1/deployments/{deployment_id}`), in the Claude API's Managed Agents beta, accepts three headers that are all listed as optional:

- `anthropic-version`, a string
- `anthropic-beta`, an array of AnthropicBeta values
- `anthropic-workspace-id`, a string

Anthropic's sample requests for the Claude API, Claude Platform on AWS and Google Cloud (Anthropic managed) all send the same two values:

```
anthropic-version: 2026-10-21
anthropic-beta: managed-agents-2026-04-01
```

Of those three samples, only the Claude Platform on AWS request sets `anthropic-workspace-id`. Authentication is handled separately from these headers, and it differs by platform.